A mystery-writing companion built on Claude Sonnet 4.5 leans on half-written assistant messages for three jobs: nudging past needless refusals on crime scenes, reminding the model of the detective's name, and resuming chapters that got cut off. Claude Sonnet 5.6 returns a 400 error for these prefills, because a conversation has to end with a user message.

All three jobs move to the user's side. For unwanted refusals, clear instructions in the user message, such as explaining that this is a fictional whodunit, are usually enough. Context reminders like the detective's name go in the user turn too. To resume a chapter, quote the partial text in a user message: "Your previous response was interrupted and ended with `[previous_response]`. Continue from where you left off." The app fills the placeholder with the text that was cut short.